A support analyst is troubleshooting a connector that keeps failing. The agency's monitoring dashboard shows the tool's name, how long it ran and that it failed, but not what the user asked or what the tool returned. He has been collecting screenshots to fill the gap.

In Claude for Government, the **Telemetry content capture** setting on the Config page addresses this. Claude Desktop's OpenTelemetry export, which an administrator points at the agency's collector with **Telemetry endpoint**, can include prompt, response, and tool content, but only for the categories selected in **Telemetry content capture**. Nothing is selected by default, which explains the missing detail. Once an administrator selects the categories he needs, Claude Desktop sends that content to the agency's own OpenTelemetry collector and never to Anthropic. Categories left unselected are not added to the export.